Birders use a trip planner whose Claude agent runs server tools to look up recent sightings. After a refusal, the developer's catch-all resend made those tools run a second time with no warning.

The recovery pattern for fallback credit (beta on Claude Platform, header `fallback-credit-2026-07-01`) prevents this. Fallback credit discounts a retry on another model when the retry carries the refusal's token. A retry without the token would run server tools again, so the Python code queues it only when the refused content shows no such blocks:

```python
types = {block.type for block in response.content}
if types.isdisjoint({"server_tool_use", "mcp_tool_use"}):
    attempts.append((messages, None))  # the tokenless retry
```

With either block present, only the token-carrying retries are tried. If the final one is rejected with a 400 error, that error reaches the planner's own code, which can display the cost or ask before the tools run again.